**Q: I've been looking all over the Claude Console for a button to redeem my Ultra plan's API credits. What am I missing?**

The claim starts on claude.ai, not in the Console. On a Claude Max or Ultra plan, the subscriber does the following:

1. On claude.ai, go to **Settings > Billing**.
2. Find the **API credits** section and select the Claude Console organization that should receive the credits.
3. Link it. Linking is how you accept the program terms.

Check your Console role before you begin, because you need to hold Admin or Billing in the organization you select. Choose carefully too: the plan links to one organization, and changing it later means contacting support. New subscribers can claim only after 7 days on an eligible plan.